**Troubleshooting: size limits on Claude Fable 5.2**

**Symptom: a text collection that was estimated to fit in 1M tokens turns out to be too large.**

Check which words-per-token estimate you used. Models released before Claude Opus 4.7 fit about 750k words into 1M tokens. The current tokenizer, introduced with Claude Opus 4.7, fits roughly 555k words, or about 2.5M Unicode characters, into the same 1M tokens. Claude Fable 5.2's context window is 1M tokens, so a 700k-word collection passes the old rule of thumb and fails the current one. At the current rate, 700k words is around 1.26M tokens. Re-estimate with 555k words and split or trim the material.

**Symptom: the plan assumes 300k output tokens from Claude Fable 5.2.**

The maximum output of Claude Fable 5.2 is 128K tokens, the synchronous Messages API limit. A larger ceiling exists as a beta on the Message Batches API, where the `output-300k-2026-03-24` beta header allows up to 300k output tokens. The models listed for it are:

- Claude Opus 5.5, Claude Opus 5, Claude Opus 4.8, Claude Opus 4.7 and Claude Opus 4.6
- Claude Sonnet 5.5, Claude Sonnet 5 and Claude Sonnet 4.6
- Claude Haiku 5.5

Claude Fable 5.2 does not appear on that list. Plan each response around 128K tokens, or pick a listed model and use batches with the header. The batch route still has a price benefit for Claude Fable 5.2: 50% off its $8 input and $40 output prices per million tokens.

**Symptom: the design expects an image as output.**

Claude Fable 5.2 takes text and images as input and returns text.